For a ferry-timetable assistant, the workspace already exists, and its developer wants the agent and a new service account described in a single configuration, even though the two need different levels of access.

The beta Anthropic Terraform provider (`anthropics/anthropic`) handles this on the Claude API with a second provider block. It sets `alias = "admin"`, `organization_id` and a `profile` naming the organization-level profile, here an `org:admin` login called `admin`. Each organization resource and data source then sets `provider = anthropic.admin`.

```hcl
provider "anthropic" {
  organization_id = var.organization_id
}

provider "anthropic" {
  alias           = "admin"
  organization_id = var.organization_id
  profile         = "admin"
}

resource "anthropic_service_account" "ci" {
  provider = anthropic.admin
  # remaining arguments: see this resource's Terraform Registry page
}
```

Claude Managed Agents resources stay on the block without an alias. At a terminal that block uses the active profile, which must be the workspace login. The admin login makes `admin` active, so `ant profile activate <profile>` switches back first.